**Q: I have a backend script that needs to call Zoom APIs with nobody logging in. Which kind of auth is that, and how do I get a token?**

That is Account Authorization, also called Server-to-Server (S2S) OAuth. The zoom-oauth skill in the partner-built Zoom plugin (in the anthropics/knowledge-work-plugins repository) describes it as the flow for backend automation without user interaction. You need the app's Client ID, Client Secret and Account ID. Send a POST to Zoom's token endpoint with the `account_credentials` grant type and the account ID in the query string. Authenticate with a Basic header that holds the Base64 encoding of the client ID and secret joined by a colon:

```bash
POST https://zoom.us/oauth/token?grant_type=account_credentials&account_id={ACCOUNT_ID}

Headers:
Authorization: Basic {Base64(ClientID:ClientSecret)}
```